Pharmacology students use a flashcard generator built on `claude-sonnet-5-6`, and a few of their requests come back declined. The developer has been pasting those prompts into a second model by hand.

Claude's SDKs can do this automatically with client-side refusal fallback middleware, a beta feature. When a response ends with `stop_reason: "refusal"`, the middleware retries the request on models from a fallback list that the developer supplies.

The supported models are `claude-fable-5-2`, `claude-mythos-5-2`, `claude-fable-5-1`, `claude-mythos-5-1`, `claude-fable-5`, `claude-mythos-5`, `claude-opus-5-6`, `claude-opus-5-5`, `claude-opus-5`, `claude-sonnet-5-6`, `claude-sonnet-5-5` and `claude-haiku-5-5`, so the flashcard app qualifies. The beta is available on the Claude API, Amazon Bedrock (including bedrock-runtime), Claude Platform on AWS, Microsoft Foundry, and Claude Models on Google Cloud in both its Anthropic managed and Google managed forms. The Rust SDK and the `ant` CLI lack the middleware.